Two prompts sit in the review queue of a museum's digital archive tool. The first asks to back up a catalog folder, and the second asks to overwrite the records in it. A curator clicks the second one first, expecting the system to keep the sequence. The overwrite starts with no backup made.

The archive agent runs on Claude Managed Agents with async tools, a beta that needs the `managed-agents-2026-04-01` header and in which the agent calls tools from scripts. Each confirmation holds only its own call, so a call that you allow can start while an earlier call still waits. The position of a request in the queue gives no protection.

The developer plans for any order. The review screen shows earlier pending calls beside each prompt, and where the museum's own code performs the overwrite, that code first checks its records for a finished backup.